The Salesforce Development plugin takes requests in natural language, and its Claude marketplace listing says there are "no slash commands to memorize." A user describes what they want to build. The listing suggests three prompts to try in a Salesforce DX project:

- "Create an Apex service class to handle Account territory assignments"
- "Generate a custom object Project__c with fields for Name, Status, Due Date, and Owner"
- "Deploy my changes to the sandbox and run the tests"